**User messages that hold only late results**

A `user` message containing only late results is something a Claude API application with async tools can send after Claude ends its turn. Late results are tool results that arrive later in the conversation than their calls. The user didn't write such a message, despite its role. The application therefore must not count it as approval of a risky call that Claude makes in its next response.